**Who gets the cost when several identities are involved in Claude API usage**

An API key is the last choice when organization spend is attributed to an identity. An attributed user takes priority over everything else. With no user, the service account is chosen, and after that the federated identity from a cloud platform. Only when none of those three applies does the usage go to the key itself. This precedence determines `group.actor`, which appears when `group_by[]=actor` is sent to Get Cost By Dimension (`GET /v1/organizations/analytics/cost`), a beta endpoint.